To notice when a shared screen changes resolution, an app can remember the previous frame's size and check each new frame against it:

```cpp
if (width != m_lastWidth || height != m_lastHeight) {
    std::cout << "[Share] Resolution changed: " 
              << width << "x" << height << std::endl;
    m_lastWidth = width;
    m_lastHeight = height;
}
```

The same frame handler first exits on a null pointer, keeps a running frame count, and prints a log line once per 30 frames. This handler is `onRawDataFrameReceived` in `ZoomSDKShareRendererDelegate`, the class from the Zoom plugin's Meeting SDK screen share example for Windows.